**Choosing how a Go program follows a Claude Managed Agents session**

A Managed Agents session produces events, and the beta namespace of the Go SDK offers several ways to observe them. The choice depends on what your program needs to see.

**You want to walk through the events a session has recorded.** Poll with the auto-paginating iterator, which handles paging for you:

```go
iter := client.Beta.Sessions.Events.ListAutoPaging(ctx, session.ID, anthropic.BetaSessionEventListParams{})
for iter.Next() {
    event := iter.Current()
    fmt.Printf("%s: %s\n", event.Type, event.ID)
}
if err := iter.Err(); err != nil {
    panic(err)
}
```

`Next` advances, `Current` yields the event, and `Err` is consulted once the loop ends.

**You want to display the agent's message as it is being written.** Use live previews, which deliver the message in incremental pieces called deltas. Request them when opening the event stream by setting `EventDeltas: []anthropic.BetaManagedAgentsDeltaType{"agent.message"}`. Joining the pieces is the SDK's job. Declare `var acc anthropic.BetaManagedAgentsEventAccumulator`, pass each event to `acc.Accumulate(event)`, and whenever an `event_delta` arrives, read the partial text from `acc.AgentMessageText(event.EventID)`.

**You want events delivered to an HTTP handler.** Use webhooks. Inside the handler, one call both checks the signature against `ANTHROPIC_WEBHOOK_SIGNING_KEY` and decodes the payload:

```go
event, err := client.Beta.Webhooks.Unwrap(rawBody, r.Header)
```

Here `rawBody` is the raw request body and `r.Header` holds the request headers. Branch on `event.Data.Type` to decide how to react.

The field names differ across the three approaches. A polled event exposes `Type` and `ID`, a preview delta is looked up by `EventID`, and a webhook's kind sits at `Data.Type`.